Kwame trains new account executives at a staffing firm. He has hundreds of recorded client calls in mind as teaching material, but he isn't sure how raw conversations become something he can use for coaching, or something that helps the firm win business. He'd prefer to do the work inside Claude, which he already uses.

Attention's listing in the Claude marketplace states its aim in one line: "Turn every customer conversation into structured data, coaching opportunities, and closed deals without leaving Claude." That is Attention's own claim about the connector. It names three outcomes, which are structured data, coaching opportunities and closed deals, and it says the work happens inside Claude. For Kwame, coaching opportunities are the relevant outcome, and Attention's connector also lets users review scorecards and create shareable snippets through natural language.